Ingrid administers her organization's GitHub repositories and cuts versions by pushing tags. Before the team adopts an agent for its open pull requests, she lists her worries: could it sign off its own work, loosen the branch settings, remove a branch, or push a version tag?

For PR Steward in an Anthropic-hosted environment, Anthropic's service blocks each of those. When a PR Steward session acts as its GitHub App (the Claude GitHub App, or the organization's own app on GitHub Enterprise Server), the service refuses these requests:

* Approving a pull request
* Changing branch protection, rulesets, or statuses
* Writing check runs
* Deleting a branch
* Pushing tags

Other actions are not on that list. Merging, turning on auto-merge, force-pushing, pushing to other branches, and dismissing a review are allowed by the service, so Ingrid controls them with GitHub's branch rules.